On the first afternoon of a hackathon, a team building a board-game rules explainer wants the smallest possible setup that lets their inexpensive model ask a stronger one for guidance. Limits and tuning can wait.

The Claude API's advisor tool (beta) fits, and its definition holds three things: a type, a name and the advisor model.

```json
{
  "type": "advisor_20260301",
  "name": "advisor",
  "model": "claude-opus-5-6"
}
```

The `model` here is the advisor, the higher-intelligence model consulted for planning. The executor, which generates most of the tokens, stays in the request's top-level `model`.

Three further fields are optional: `max_uses` caps consultations per request, `max_tokens` bounds the advisor's output per call, and `caching` caches the advisor's prompt. Claude Opus 5.6 requires data retention, so an organization that doesn't meet that requirement gets `400 invalid_request_error` and should use `claude-opus-5-5` as the advisor.